A hook that allows an MCP (Model Context Protocol) tool call does not always settle the matter. In one setting, Claude Code 2.1.314 (October 30, 2026) started reading that allow as if the hook had given no answer at all, which left either the classifier or a permission prompt to decide. The setting where this applied is auto mode within Cowork cloud sessions.